**On macOS with the Zoom Meeting SDK, any client that has the breakout controller can close all the rooms, can't it?**

No. The breakout rooms reference in the partner-built Zoom plugin (anthropics/knowledge-work-plugins) marks the macOS call `requestCloseAllBreakoutRooms` as host only. It is one of three Objective-C methods shown on `ZoomSDKBreakoutRoomsController`, the controller you obtain from the meeting service's `getBreakoutRoomsController`. The other two are `requestJoinBreakoutRoom:`, which takes a room ID and joins that room, and `requestLeaveBreakoutRoom`, which leaves it. With the controller stored in `boController`:

```objc
// Join breakout room
[boController requestJoinBreakoutRoom:@"room-id"];

// Leave breakout room
[boController requestLeaveBreakoutRoom];

// Close all rooms (host only)
[boController requestCloseAllBreakoutRooms];
```